**Q: We set `chatSessionRetentionDays`, yet new conversations on our PCs that can't run Claude's virtual machine aren't being deleted on that schedule. Those machines only have chats, right?**

Not since Claude Desktop v20.3155.1 (2026-12-24). For third-party (3P) deployments, that release added tasks on most computers that can't run Claude's virtual machine. These tasks have no shell. Scheduled tasks began to run on those computers as well.

The retention effect follows from that: new conversations on those computers became tasks. The setting that deletes them is `taskSessionRetentionDays`, which also goes by its older name `coworkSessionRetentionDays`. `chatSessionRetentionDays` does not delete them. Set the task retention key to the period that you want for new conversations on those machines.